Reviewing a draft quarterly report for a gift shop, a part-time finance lead sees an ad return far beyond anything she has met in retail. The arithmetic checks out, yet the result feels impossible.

The chain-seams guide in Anthropic's Small Business plugin describes this as the tell of a mismatched base: "A ratio that comes out an order of magnitude better than the industry has any right to be." Such a result usually deserves suspicion because, as the guide shows, a whole-company total can slip into a calculation done by a skill that measures only one channel. In its example, a campaign with a real 4.7× return reported 194× once company revenue stood in for online revenue.

The check comes before reporting. She should look at which figures went into the ratio and confirm that they cover only what the channel can reach.